**Q: We've narrowed things down to a few new developments in France, and honestly location is what will decide it, since I need to be near a train station and my partner wants a school close by. I heard the M2Immo plugin for Claude can show distances like that. Is that true?**

It is, provided the developments are in the M2Immoneuf catalogue. The M2Immo plugin includes a skill called `comparer-programmes-et-lieux`, which compares several new-build residences from that catalogue and places them on a map. It gives distances to reference places, and the ones named in its French description are "travail, gare, école", meaning work, train station and school. Both of your criteria are on that list. The same skill also covers PDF plans.